**Web chat versus webhook surfaces in the Chat SDK × Claude Managed Agents quickstart**

The research analyst in `managed-agents/chat-sdk` (anthropics/claude-quickstarts) ships on the web adapter of Vercel's Chat SDK. A Slack, Teams, Discord, Telegram or WhatsApp adapter can be added next to the web one in `src/bot.ts`. The bridge to Managed Agents stays the same, but those five are webhook surfaces and differ from the web in four respects.

| | Web adapter | Webhook surfaces |
|---|---|---|
| Turn handling | Handler awaits the turn | Ack in seconds, post later; dispatch fire-and-forget |
| Session lookup | Conversation ID is the session ID | Create a session per new platform thread and keep the mapping |
| "Brief ready" card | Web fallback rendered as a styled card | Renders natively |
| Tool-call trace | Collapsible list | Raw text; filter or restyle per surface |

On the web, sharing one ID means nothing has to be stored. The sidebar reads `sessions.list` through `GET/POST /api/sessions` (backed by `/v1/sessions`), and transcripts replay from `sessions.events.list` through `GET /api/history` (backed by `/v1/sessions/{id}/events`). That shortcut does not travel to a webhook platform, where the handler has to keep its own thread-to-session mapping.

The last two rows concern the items that close every research turn. The trace is a fenced `tools` code-block message recording the turn's tool calls, and `toolsFence` in `src/brief.ts` re-derives it from the event log on replay. After it comes the card, a Chat SDK JSX component defined in `src/card.tsx`.